**Q: I gave my agent a 64,000-token task budget, so the Claude API will cut it off at 64,000, right? Also, where exactly does the setting go?**

It will not cut the agent off. Task budgets (beta) are advisory: the model gets a token countdown to pace against, but the Messages API does not halt generation at the budget. The enforced limit is `max_tokens`, which applies per request. The setting belongs in `output_config.task_budget`, as in this Python SDK call to Claude Opus 5.6:

```python
client = anthropic.Anthropic()

with client.beta.messages.stream(
    model="claude-opus-5-6",
    max_tokens=128000,
    output_config={
        "task_budget": {"type": "tokens", "total": 64000},
    },
    messages=[
        {"role": "user", "content": "Review the codebase and propose a refactor plan."}
    ],
    betas=["task-budgets-2026-03-13"],
) as stream:
    response = stream.get_final_message()
```

Here 64,000 is the target for the full agentic loop, and 128,000 is the hard ceiling on this single request.